An operations director has been asked by her board how long it would take to get an AI coworker into the hands of about a thousand staff. She wants a real example, including where the plan slipped.

Anthropic's customer case study on the media agency Brainlabs gives one. The original target was to have Claude live across the entire workforce in one week; the rollout of Claude Cowork actually took four weeks. In that time it reached about 1,000 employees, and those employees authored roughly 400 skills, the reusable automations that sit on top of Cowork. The case study reports a 91% adoption rate in North America. For her estimate, the useful pair of numbers is one week planned against four weeks delivered, with the library of skills being written by staff during those same four weeks and still growing afterward.